In the 1.x line of the `anthropic` Python SDK, `omit` is the way to remove a header during header merging, and it ignores capitalization when it looks for the name. Applied to `x-team`, it also removes a header that was written as `X-Team` or `X-TEAM`. This mirrors how 1.x merges `default_headers`, `extra_headers`, `with_options(default_headers=...)` and `ANTHROPIC_CUSTOM_HEADERS`, where names are likewise matched whatever their casing.